Ambient listening is an emerging healthcare capability that can generate clinician notes directly from patient conversations. KPMG US Vice Chair Todd Lohr used it in a November 2026 interview with Anthropic as an example of AI's value, saying physicians had told KPMG this type of tool could give them back hours each day, while clinicians remain firmly in the loop. Lohr also warned that the same technology can create security and safety challenges and that some people will use it for nefarious reasons, so the industry needs a responsible, safe, and secure framework for deployment.